**Decision guide: should your Inference hooks server police requests or only archive them?**

With Inference hooks, a feature limited to Claude Enterprise organizations, Anthropic calls your AI security server over HTTPS for each governed request, sends the transcript in a payload called a frame, and waits for an allow or deny verdict. What you want from that call determines the design.

*You want transcripts as they happen and have no intention of blocking anything.* Build an always-allow archive. It replies `{"action": "allow"}` to every frame with no conditions and stores the frame afterward. The order matters: sending the verdict ahead of the storage step keeps your round trip off the critical path of the person using Claude.

*You are weighing a job that polls the Compliance API for transcripts.* The always-allow server is the push-based alternative. Anthropic delivers frames to your endpoint in real time, so your side does not have to keep asking.

*You want to stop certain requests.* Your server must return denials, which brings two further obligations:

- Users read your words. The `deny_reason` you return is shown to the person whose request was blocked, cut off at 500 characters. Use it to say what they should change, for instance the kind of content to take out. A scanner code meaningful only to your team does not help them.
- Denials leave a trail on Anthropic's side. Each one becomes an `inference_hooks_request_denied` compliance activity in the Activity Feed, carrying the `reference_id` your server returned with the verdict.

An archive that never denies has no `deny_reason` text to write, and its main design concerns are response order and storage.